The server-issued-ID rule in Anthropic's "A guide to the anatomy of effective commerce agents" (September 2, 2026) has the harness, the code around the model, keep a per-session record of every ID the server has handed the model. That record is the only key any write or render will accept. The cart takes only product IDs the server returned to that session, and the merchant tools take only listing and campaign IDs the agent has actually read. An ID that was hallucinated, pasted by a user, or planted in a review is refused before the backend sees it.